**"Model IDs and versioning": three topics on one page**

"Model IDs and versioning" belongs to the Claude Platform docs and explains how three things work: model IDs, aliases and pinned snapshots. A model ID is the string that names a model on a platform, such as `claude-opus-5-5` for Claude Opus 5.5 on the Claude API. When a question concerns any of those three topics, the address to open is https://platform.claude.com/docs/en/about-claude/models/model-ids-and-versions.